**Q: My plan was to take raw Claude and train it into an assistant myself before launch. How do I kick off that job through the API?**

Two parts of that plan need changing. First, the Claude API does not currently offer fine-tuning, meaning further training of a pretrained model on additional data, so there is no such job to start. If you want to explore the option, ask your Anthropic contact. Second, Claude isn't "raw." It is not a bare language model, because it has already been fine-tuned to be a helpful assistant. The step you were planning, turning a pretrained model into an assistant, was done before you sent your first request.